**Q: I have a nice Anthropic CLI profile set up. Can I reuse it through `profile` when Terraform points at AWS or Google Cloud?**

No. The Anthropic Terraform provider, which is in beta, refuses `profile` when `platform = "aws"` (Claude Platform on AWS) or `platform = "google_cloud"` (Claude Models on Google Cloud, Anthropic managed). It refuses `organization_id` on those two platforms too, so remove both arguments from the provider block.

On either platform the provider uses the cloud's credentials in place of Claude API credentials, so authentication comes from AWS or Google Cloud. Fewer resources are available there as well. Check the Terraform provider docs at https://platform.claude.com/docs/en/cli-sdks-libraries/sdks/terraform.md before assuming that everything you manage on the Claude API carries over.